**Where's the Mythos upgrade doc? Scanned the list of Claude migration guides for an entry starting with "Mythos" and came up empty.**

Look under Fable. The move to Claude Mythos 5.2 is covered in a shared guide whose title leads with the other model: "Claude Fable 5.2 and Claude Mythos 5.2 migration guide". That one guide documents migrating from previous Claude versions to either Claude Fable 5.2 or Claude Mythos 5.2. It is the only combined entry among the four Claude Platform migration guides, since Claude Opus 5.6, Claude Sonnet 5.6 and Claude Haiku 5.5 each get a guide of their own.